**Q: I was about to write a nightly cron job to clear out old uploads from Claude's Files API. Is there a built-in time-to-live I'm missing?**

There is, and it's called file expiration. It was part of the current response format when the Files API left beta on the Claude API on August 19, 2026. You set `expires_in_seconds` when you upload the file, and the file object reports its expiry in the `expires_at` field.

One condition applies: this format went to requests sent without the `files-api-2025-04-14` beta header. A `/v1/files` request that still carried the header kept working but returned the previous response format. If you don't see `expires_at` on your file objects, check whether your client is still sending that header.